The FiftyOne plugin for Claude includes a group of core data skills that move datasets in and out of FiftyOne, Voxel51's open-source platform. On the import side they read datasets from local directories or from Hugging Face Hub, with support for COCO, YOLO, VOC, KITTI and more. On the export side they write datasets out to popular formats.